CREparser Deal Review, a Claude marketplace connector that reviews commercial real estate deal documents, gives its general document and account tools the prefix `cre_`. Eight tools with that prefix appear in its listing, separate from the tools named for particular document types such as leases or loans:

```
cre_account
cre_combine_pdfs
cre_delete
cre_open_upload
cre_prepare_upload
cre_read_document
cre_read_pages
cre_search_text
```